**Q: For linting and formatting in Claude Code, I figure a hook is more dependable than telling Claude to remember to do it. Correct?**

Correct, by Anthropic's account. A hook is a script that runs at a key moment in Claude Code, triggered by an event. In its May 2026 article on how Claude Code works in large codebases, Anthropic says that for automated checks like linting and formatting, hooks enforce the rules deterministically. It adds that they produce more consistent results than relying on Claude to remember an instruction. The same article lists "Using prompts for things that should run automatically" as a common confusion that Anthropic sees around hooks.